**Hooking my remote MCP server into a Claude plugin. Where does the URL go, and can I drop my API key in next to it?**

The URL goes in `.mcp.json` at the plugin root, under `mcpServers`:

```json
{
  "mcpServers": {
    "expenses": {
      "type": "http",
      "url": "https://mcp.example.com/mcp"
    }
  }
}
```

Here `expenses` names the server entry, and `url` points at your remote MCP server.

Keep the API key out. Every person who installs the plugin receives its files, so any key or other secret in `.mcp.json` would be handed to all of them. On claude.ai and in Cowork, users sign in individually through your server's OAuth flow when they connect it.